**Q: I came across something called FMP while browsing Claude's marketplace. What is it?**

FMP is a plugin listed in the Claude marketplace on claude.com, under the tagline "Comprehensive financial market data." It provides financial data through a suite of tools, and that data is both real-time and historical, so it serves questions about current markets as well as past periods. The listing sits at https://claude.com/marketplace/plugins/fmp and carries an "Add to Claude" link. Among the subjects it covers are stocks, crypto, forex and SEC filings, and users can do things such as look up company fundamentals or pull financial statements.